**`feedbackDrafts` (removed Claude Code setting)**

`feedbackDrafts` was a key in Claude Code's settings, grouped with the privacy and telemetry keys. It was removed on December 7, 2026, and the Claude-drafted feedback feature was removed together with it. The name resembles `feedbackSurveyRate`, which is a different key that remains available and sets the probability that the session quality survey appears.